**Handing your tools to the runner: before, after or inside the request**

Registering tools with the SDK tool runner (beta) looks different from one language to the next. C# keeps them outside the request object and passes them second, as below. Go also separates them but passes them first, as a `[]anthropic.BetaTool` given to `NewToolRunner` before `anthropic.BetaToolRunnerParams`. Java puts each into the builder with `.addTool(...)`. Ruby, PHP, TypeScript and Python use a named `tools` parameter.

```csharp
var runner = client.Beta.Messages.ToolRunner(
    new MessageCreateParams
    {
        Model = Model.ClaudeOpus5_6,
        MaxTokens = 1024,
        Messages = [new BetaUserMessageParam { Content = "What's the weather in Rome?" }],
    },
    [getWeatherTool, calculateSumTool]
);
```